**Optional headers when deleting a skill version in the Claude API**

When deleting a version of a skill through the Claude API, a caller can attach two optional string headers. One holds a version value such as `2026-10-21`, and the other holds a workspace ID. Neither is marked as required in the definition of the Delete Skill Version endpoint (`DELETE /v1/skills/{skill_id}/versions/{version}`). The header that carries the value `2026-10-21` is named `anthropic-version`, and the header that carries the workspace ID is named `anthropic-workspace-id`.